**I suspect a Canva autofill job can report success and still contain the wrong images. Is that a real risk, or am I being paranoid?**

It is a real risk, and the canva-creator skill in Anthropic's small-business plugin warns about it. A result of `status: success` on an autofill job means only that Canva accepted the request and produced a design. It does not confirm that the design holds the right images. If an `asset_id` was empty, stale or wrong-typed, the job still returns `status: success` and the design renders with default placeholder graphics. According to the skill, the only way to know is to look at the rendered output, so Claude is told to export each design and check it visually before presenting it to the owner.